One tool makes up the whole tool list of the Legora plugin for Claude, as shown on the plugin's Claude marketplace page. The plugin exists so that legal questions can be asked and answered with grounded responses and citations, and its Legora MCP server supports jurisdiction-scoped research using Legora's legal research capabilities where available. That lone tool is named as follows:

```
ask_legora
```